An early pass is good news for a Claude migration focused on cost, but it leaves a gap: the best attainable quality is unknown. The search is built to avoid running the top model tier at high effort, so nothing in its results marks the ceiling. Most teams want that figure a single time. Getting it takes one additional eval run, declared in advance and kept apart from the cost walk, which is called the quality-reference cell.